**Only our design team needs a certain plugin. Do plugin settings in Claude have to be the same for the entire organization?**

Not on an Enterprise plan. There, admins can override the organization's plugin installation preferences for specific groups. Those preferences are the four options in the organization's plugin marketplace: "Installed by default," "Available to install," "Required," and "Not available." In your case, you could have the plugin installed automatically for the design team while hiding it from everyone else. Group-level overrides are an Enterprise capability, and the Help Center article "Manage plugins for your organization" has the details.